**Q: How do I turn on SharedArrayBuffer for a Zoom Web SDK app? Is it a server setting?**

It is done on the server. The HD Video Resolution guide in the partner-built Zoom plugin (Anthropic's knowledge-work-plugins repository) explains that SharedArrayBuffer, which Zoom Web SDKs need for features such as sending 720p video, requires two Cross-Origin Isolation headers: `Cross-Origin-Opener-Policy: same-origin` and `Cross-Origin-Embedder-Policy: require-corp`. In Express.js, the guide sets both in middleware:

```javascript
app.use((req, res, next) => {
  res.setHeader('Cross-Origin-Opener-Policy', 'same-origin');
  res.setHeader('Cross-Origin-Embedder-Policy', 'require-corp');
  next();
});
```

For Nginx, it adds the same two headers with the `add_header` directive:

```nginx
add_header Cross-Origin-Opener-Policy same-origin;
add_header Cross-Origin-Embedder-Policy require-corp;
```